A game studio uses Claude to write character dialogue and has separate Anthropic organizations for testing and production. Its developer copied an AWS KMS key policy between them and is unsure which organization ID ended up in it.

When adding a customer-managed encryption key (CMEK), your own key for protecting Claude data, the **Add key** dialog shows an **Organization ID for the key policy**. On both Claude Platform and Claude Enterprise, check that the policy contains that value before pasting the ARN into **KMS key ARN** and clicking **Add**. The ID belongs in this condition of the statement that lets Anthropic encrypt and decrypt:

```json
"Condition": {
  "StringEquals": {
    "kms:EncryptionContext:anthropic:org_uuid": ["<ORGANIZATION_UUID>"]
  }
}
```

The value is the UUID without the `org_` prefix. The condition has to stay in the policy, because verification fails without it.